`max_content_tokens` is an optional Number in the `web_fetch` config of the `anthropic_beta_bedrock_agent` resource in the Anthropic Terraform provider. It gives the maximum number of tokens of fetched text content to include in context, counted per call. Binary content such as PDFs is not subject to it. The value 5000 below is only an illustration.

```terraform
tools = [{
  agent_toolset_20260401 = {
    configs = [{ web_fetch = { max_content_tokens = 5000 } }]
  }
}]
```